**Q: I'm starting a new Claude Code plugin. I assumed a slash command in `commands/` gets loaded differently from one in `skills/`, so I need `commands/` for slash commands. Right?**

No. According to the example-plugin in the anthropics/claude-plugins-official repository, a file in the `commands/*.md` layout and a file at `skills/<name>/SKILL.md` are loaded identically, and file layout is the only thing that differs. The example-plugin calls `commands/*.md` a legacy format and advises new plugins to prefer the `skills/<name>/SKILL.md` directory format. It includes both versions for comparison: the legacy `commands/example-command.md` and the preferred `skills/example-command/SKILL.md`. For a new plugin, use the `skills/` directory.